Re-rendering the system prompt or the tool list at the moment a Claude API conversation changes models, and keeping the new version afterward, is a genuine history edit under preserved thinking, which verifies the conversation ahead of each replayed thinking block. A notice that a fallback is active does this, and so does a prompt that depends on which model responded last. The names to look for after a switch are `predecessor_missing`, `tool_schema_changed`, `tool_set_changed` and `system_rerendered`.